**When an AI answers better in one language**

Suppose an AI model writes stronger replies in specific languages, or keeps falling back on the same kinds of answers and viewpoints. No stereotype appears and no political party is mentioned, yet Anthropic, the maker of Claude, still describes this behavior as bias. These are the less direct forms of AI bias, and they sit alongside the two forms most people already recognize: stereotyping and political bias.